When a peer in a Zoom Video SDK session starts video, the app should attach a video element, and when the peer stops video, the app should detach it. The app should also have listeners for two kinds of events: changes in peers' video state, and joins and leaves. These three duties appear together under the heading "Rendering Is Event-Driven" in the Video SDK session lifecycle reference, a file of the partner-built Zoom plugin in the GitHub repository anthropics/knowledge-work-plugins.